The `src/internal/qs` directory in the GitHub repository anthropics/anthropic-sdk-typescript contains a vendored version of neoqs, meaning a copy of that project's code kept inside the repository. Neoqs is a TypeScript rewrite of qs, a query string library. The directory has its own license file, `src/internal/qs/LICENSE.md`, which is the BSD 3-Clause License. Its copyright line reads "Copyright (c) 2014, Nathan LaFreniere and other contributors".